# Decision Guide: Whether to Use Contextual Retrieval, and With How Much Context

In a retrieval-augmented generation (RAG) pipeline, documents are split into chunks for search, and each chunk loses its tie to the document around it. Contextual retrieval, a technique from Claude Academy's "Claude with Amazon Bedrock" course, raises pipeline accuracy by asking Claude to write a short situating snippet for each chunk. Two decisions come up.

## Is it worth adding?

| Your documents | What to expect |
|---|---|
| Simple | The improvement may not be dramatic. |
| Complex, with intricate cross-references and dependencies between sections | The technique becomes increasingly valuable as complexity grows. |

A research report in which one incident is cited in both the software engineering section and the cybersecurity section has the kind of cross-reference that favors the technique.

## What should Claude see alongside the chunk?

**The document fits in a single prompt.** Send the entire source document with each chunk.

**The document is too large for a single prompt.** Send a reduced set of context instead. This gives Claude enough information to generate meaningful context without overwhelming the prompt. Choose two groups of chunks:

- A few chunks from the start of the document, because these often contain summaries or abstracts.
- The chunks immediately before the target chunk, because these provide local context.

Take a document split into nine chunks, where chunk 9 is the one being contextualized. The prompt can carry chunks 1 to 3 from the opening, plus chunks 7 and 8 as the immediate predecessors. Chunks 4, 5 and 6 stay out of the prompt.